To keep strangers from waking its set-list planning agent, a concert promoter hid the trigger URL behind a long random path. The handler still accepts any JSON that arrives there.

Signature verification is the proper check for a webhook-triggered self-hosted worker in Claude Managed Agents (beta). With `ANTHROPIC_WEBHOOK_SIGNING_KEY` exported on the handler host, one Python SDK call verifies a delivery and parses it into an event:

```python
import standardwebhooks

async def handle(raw: bytes, headers: dict[str, str]) -> tuple[dict[str, str], int]:
    try:
        event = client.beta.webhooks.unwrap(raw.decode(), headers=headers)
    except standardwebhooks.WebhookVerificationError:
        return {"error": "signature verification failed"}, 401
    ...
```

Here `client` is an `anthropic.AsyncAnthropic` instance, and `unwrap()` receives the raw body, decoded to a string, with the request headers. A failed check raises `standardwebhooks.WebhookVerificationError`, which the handler answers with 401. The `standardwebhooks` package is installed by the `anthropic[webhooks]` extra.